**Can one Claude Managed Agents session on Bedrock run its tools on my laptop while another runs them in AWS, or am I locked into one place?**

You can mix them, because the sandbox is chosen separately for each session. In the Claude Managed Agents beta on Amazon Bedrock, an agent's built-in tools, known as its agent toolset, execute inside a sandbox that has two possible homes: your own AWS account or your own machine.

A session you start while developing can use the sandbox on your machine, and a later session can use the one in your AWS account. You make the selection when you create the session, by setting its `environment_id` to the Amazon Resource Name (ARN) of the sandbox where the tools should run.